**Design note: keeping a Claude Code channel session moving while you are away**

Channels (research preview) let an MCP server push chat messages, alerts, and webhooks into a running Claude Code session, so Claude can act when nobody is at the terminal. Events arrive only while the session is open, which means an always-on setup runs in a background process or persistent terminal. The design question is what happens when the session needs a human.

**Default behavior.** If Claude hits a permission prompt while you are gone, the session pauses until you answer.

**Remote approval.** A channel server that declares the permission relay capability can forward such prompts to you, so you can approve or deny from elsewhere. Only servers declaring that capability can do this. The channel's sender allowlist also gates the relay, and anyone able to reply through the channel can approve or deny tool use, so add only senders you trust with that authority.

**Skipping prompts.** For unattended use, the `--dangerously-skip-permissions` flag bypasses most prompts. Two limits apply: it belongs only in environments you trust, and the actions that no permission mode auto-approves still apply even with the flag set.

**Other terminal input.** Permission prompts are not the only thing that can wait on a person. When channels run in non-interactive mode with `-p`, Claude Code disables tools that need terminal input, such as multiple-choice questions and plan mode approval, so the session never stalls waiting for that input.

All of this assumes claude.ai or Console API key authentication; channels are unavailable on Amazon Bedrock, Google Cloud's Agent Platform, and Microsoft Foundry.